**Finding out whether a CAD model can produce the requested variants**

Generating design variants from a CAD model depends on the model being able to do what is requested of it. Anthropic's Claude for Manufacturing plugin builds its design-space-explore skill on that assumption, so one step has to find out whether it holds. That step is placed ahead of generation, with the instruction "This runs before generation, not after." The skill calls it the parametric check.